After an update has been published through the paid EAS Update service, its health can be checked by payload size, crash rates, unique users, counts of installs and launches, and how users on each channel divide between embedded and over-the-air (OTA). The Expo plugin in the Claude marketplace has a skill for these checks, named `eas-update-insights`.